Lena is an account director at an agency that runs email marketing for a bakery chain, a dentist and a boutique hotel, among others. On Monday mornings she wants one view of how all her clients' campaigns are doing, without checking each account separately.

Her clients' campaigns live in Campaign Monitor, a marketing platform for creating, sending and measuring campaigns, and it has a plugin in the Claude marketplace. For agencies, the plugin lets a user ask across every client account they manage in one question. Lena can therefore put a single plain-language question to Claude and have it span all the client accounts under her management. The connector only sees what she can already see in Campaign Monitor, so its reach matches her own access.